**Q: My plan was to define the MCP server and its login secret together in one place on the agent. Does Claude Managed Agents work like that?**

It separates the two. With the MCP connector in Claude Managed Agents, the agent carries the declaration of the MCP server, while the credentials come from a vault, the Managed Agents resource that holds credentials. Those vault-based credentials are injected at the session. In practice you have two jobs at two levels: declare the server when you set up the agent, and keep the secret in a vault so that it can be injected at the session level.